**Q: I stop listening at the first `span.outcome_evaluation_end`, since that means grading is finished. Right?**

Not always. In Claude Managed Agents on Amazon Bedrock (beta), that event marks the end of one outcome evaluation cycle, and its `result` field holds the verdict that decides what comes next.

A `result` of `needs_revision` means that the criteria were not met and another evaluation cycle follows, so keep listening. The other four verdicts are terminal, with no further evaluation cycles after them:

- `satisfied`
- `max_iterations_reached`
- `failed`
- `interrupted`

Terminal refers to evaluation cycles. After `max_iterations_reached`, for example, one final acknowledgment turn still follows before the session goes idle.